Ingrid's test script starts a session on her company's runners and then sleeps for a fixed five minutes before looking for an answer. Fast runs waste time, and she picked the number by guessing.

Claude Code's example test script for self-hosted environments (public beta, Team and Enterprise plans) polls instead. A Stop hook on the runner writes each turn's final reply to `$E2E_REPLY_DIR/<session_id>.txt`. Every second, the script checks that file with `grep -qF` for the sentinel, the exact phrase Claude was asked to say, and it fails after 90 seconds. In shortened form:

```bash
await_reply() {
  local expect="$2" f="$E2E_REPLY_DIR/$1.txt"
  local deadline=$(($(date +%s) + 90))
  while :; do
    if [ -f "$f" ] && grep -qF -- "$expect" "$f"; then
      return
    fi
    [ "$(date +%s)" -lt "$deadline" ] || exit 1
    sleep 1
  done
}
```

Ingrid should tune the 90-second timeout to her environment's cold-start time.